CSAT, short for customer satisfaction, is a score that captures how happy customers are overall with the support process. Post-interaction surveys are often the way it is measured. Because effective routing contributes to higher satisfaction, CSAT is one of the common success criteria for a Claude ticket router, and it can serve equally when no LLM is used. The goal is 90 percent or higher, and top performers often achieve at least 95 percent.